Hana, a new general counsel at a furniture retailer, installed Anthropic's Commercial Counsel plugin an hour ago and immediately hands it a supplier contract. She has not yet told it anything about how her team negotiates.

The first step of the `/commercial-legal:review` skill is to load the team's playbook from `~/.claude/plugins/config/claude-for-legal/commercial-legal/CLAUDE.md`. When that file still holds placeholders, the skill instructs Claude to go no further and to prompt: "Run `/commercial-legal:cold-start-interview` first — I need to learn your playbook before I can review against it."

The reason is that the review measures an agreement against the team's own positions. The cold-start interview, a conversation of about ten minutes, writes the practice profile by asking about matters such as playbook positions and escalation rules. Hana runs it and then returns to the contract.